**Anatomy of the final response in programmatic tool calling**

The final response closes a programmatic tool calling workflow on the Claude API (`code_execution_20260120` or later) once the code execution completes. A `code_execution_tool_result` block comes first. Its `content` is a `code_execution_result` with `stdout`, `stderr`, `return_code` and `content`. Claude's `text` answer follows, and `stop_reason` is `"end_turn"`.

```json
{
  "content": [
    {
      "type": "code_execution_tool_result",
      "tool_use_id": "srvtoolu_abc123",
      "content": {
        "type": "code_execution_result",
        "stdout": "Analysis complete. Top 5 customers identified from 847 total records.",
        "stderr": "",
        "return_code": 0,
        "content": []
      }
    },
    { "type": "text", "text": "I've analyzed the purchase history from last quarter." }
  ],
  "stop_reason": "end_turn"
}
```